**Q: Our management console says the Claude for Government profile was delivered. Doesn't that prove Claude Desktop picked it up?**

It doesn't, so check the app itself. Launch Claude Desktop and look for **Sign in with your organization** on the sign-in screen. The claude.ai option is hidden if the profile sets `disableDeploymentModeChooser` to true. If only the claude.ai sign-in appears, the configuration did not reach the app.

Next, open the in-app configuration window on a device that received the profile through your management system. It should be read-only, with a banner noting that your organization manages the configuration. An editable window means that no recognized key reached the app, even if the console reports the profile as delivered.